**tres-wallets-upload: wallets that already exist in Tres**

The tres-wallets-upload skill of the TRES Finance plugin for Claude Code treats a wallet that already exists in Tres Finance as a warning, not an error. Claude marks it with a ⚠️ warning in yellow and proceeds, because the API will update the existing wallet. A duplicate within the batch itself is handled differently: both rows are marked as errors.